Confirming what Claude sent to a connector through a file takes a hash comparison, because any tool's output can imitate the entries that hold such text. Results that a connector saved to a file cannot be verified this way, as they have no hash. For sent text in a Compliance API remote session transcript (Claude Enterprise), start from an entry that was not truncated and drop its first line. Hash the remaining UTF-8 text with SHA-256, then match the result against the hash in the `sha256:<hash>:<path>` reference inside the `tool_use` `input`.